**Q: I know exactly what I want marked. If I tell `/pdf-viewer:annotate` precisely what to do, my understanding is that it drops the "sound good?" step. Correct?**

Correct. The `/pdf-viewer:annotate` command, part of the PDF Viewer plugin in Anthropic's anthropics/knowledge-work-plugins repository, has a manual mode for this case. When you give explicit instructions, such as "highlight paragraph 3" or "stamp CONFIDENTIAL on every page", Claude is told to skip the proposal step and execute directly. One check remains in place: Claude is still told to confirm the result with a screenshot. This differs from the AI-driven default workflow, in which Claude describes its planned annotations and applies them on your approval.